**Prompts show up as `<REDACTED>`**

Owen, a solo developer, wants to learn which of his requests to Claude Code take longest. His trace viewer lists each turn, but the text of what he typed reads `<REDACTED>`, so he keeps a notes file to remember it.

In Claude Code tracing (beta), each turn opens a `claude_code.interaction` span. Its `user_prompt` attribute holds `<REDACTED>` unless `OTEL_LOG_USER_PROMPTS` is set. To see the text, Owen adds that variable to his tracing setup:

```bash
export CLAUDE_CODE_ENABLE_TELEMETRY=1
export CLAUDE_CODE_ENHANCED_TELEMETRY_BETA=1
export OTEL_TRACES_EXPORTER=otlp
export OTEL_LOG_USER_PROMPTS=1
```

Two related attributes on the same span have no such gate. `user_prompt_length` gives the prompt's length in characters, and `interaction.duration_ms` gives the wall-clock duration of the turn. Owen can compare prompt size with turn time even while the text stays redacted.